A product designer who codes in Claude Desktop opens a new session on her managed laptop. The plugins she had in the app are missing, and so are the skills she enabled on her claude.ai account.

The cause is the managed setting `disableSideloadFlags`, included in Claude Code's HIPAA settings example in the anthropics/claude-code repository. That settings file governs local sessions in the Code tab of Claude Desktop and, by default, Cowork. With `disableSideloadFlags` on the computer, Claude Desktop passes none of the plugins it manages to Code tab or Cowork (local mode) sessions. Code tab sessions also start without the skills enabled for the developer's claude.ai account.

The key is one of several in the example that make plugins, skills and agents come from managed settings. The README tells administrators to announce this loss before deployment.